Reading records of activity in a Claude organization is one job, and reading the chats and files that people create in Claude apps is a further one. The first is the base capability and the second is added in Claude Enterprise. Both jobs belong to the Compliance API. Where a company has a parent organization, which holds linked Claude Console and Claude Enterprise organizations, this API is turned on once for the parent and applies to every linked organization.